The portfolio-rebalance-review skill, part of Anthropic's Claude for Financial Advisors plugin, tells Claude how to find out whether BlackRock Advisor Center is available as a model source. Claude looks in its tool list or runs a `ToolSearch` by the platform's name, and it never guesses an `mcp__blackrock__*` prefix. `ListConnectors` is used only to explain a gap. When reading connector status, the field that counts is `enabledInChat` rather than `connected`. Step 1 of the skill checks for a portfolio platform the same way.